**What is a "gateway" in Claude Tag, and why would I use one instead of giving Claude an API key for our internal service?**

A gateway is a service that you run between Claude and your internal systems. It lets Claude Tag call those systems with a short-lived, signed identity token in place of a stored credential. Every request Claude sends to the gateway carries that token, which names your organization and the agent making the request. An agent is Claude's identity in one Slack channel.

Your gateway checks the token, decides what that agent may do, and forwards the request using your own credentials. As a result, no long-lived credential for your systems is stored in Claude.